# What Claude writes, and how long it takes

Part of the wait in a Claude API application comes from generation: the visible text and the thinking that the model produces. The right lever depends on which of the two dominates.

When visible output is long, the first step is to produce fewer output tokens. An output shape, structured outputs and the removal of commentary between tool calls all serve this purpose. Only afterwards is faster output worth considering, either with Fast mode at a higher cost or by changing the model. Shortening carries risk, since a shape may exclude content that the task requires, and an agent's shorter replies alter its later steps.

When thinking accounts for most of the output, the effort setting is the lever. It can be lowered overall, or per message where turns differ from one another. Turning thinking off entirely is the steepest trade. Both moves exchange capability directly for speed, and their effect should be checked on the typical wait as well as the slow tail, meaning the few tasks that take far longer than the rest.

The model itself may be larger than the task needs. Model and effort are then swept together on the project's eval. A faster model isn't automatically a faster task, and moving to another model is a migration.

Silence before the first visible output is a separate problem. Streaming, the thinking display, a status line, a spoken holding phrase and having no thinking up front all address it. Their main effect is on how long the wait feels, more than on its actual length, and a display setting can even push the first text later. Streaming is worth proposing when someone watches the response arrive, and not for a caller that nobody watches.